Claude's cloud platforms fall into two groups, Anthropic-operated and partner-operated. The Anthropic-operated group includes Claude Platform on AWS, Claude Models on Google Cloud (Anthropic managed), and Microsoft Foundry, which is on Microsoft Azure. The partner-operated group includes Claude Models on Google Cloud (Google managed) and Amazon Bedrock, which is on AWS. Feature availability for Claude varies across these platforms.